**Scoping brief: four things to settle before building on Claude Platform OAuth**

A product lead and an engineer can use this brief when estimating an integration.

**Release stage.** The feature is prerelease software that Anthropic provides as a Beta Service, and it might not be suitable for production use. Endpoints, parameters and behavior can all change during the beta, so the estimate should leave room for rework. The governing documents are the developer's agreement with Anthropic, such as the Commercial Terms of Service, plus the Service Specific Terms.

**Kind of request.** Decide whether the product includes sign-in. Sign-in requests use the general endpoints and parameters reference together with a dedicated one, "Sign-in scopes, tokens, and claims". Where the two disagree, the sign-in reference is the one to follow, so code written for a billing connection needs a review against it before reuse.

**Customer records.** A billing connection begins with a pushed authorization request (PAR), a back-end `POST` that names the customer through `user_profile_id`. The profile belongs to the developer's organization, represents the customer and can't be archived. The same request sets `scope` to one of two values: `billing:attribution`, or `billing:attribution offline_access` when the app also needs a refresh token.

**Base URLs.** Plan for two. `auth.claude.com` handles authorization, PAR, token and revocation requests, the last at `https://auth.claude.com/v1/oauth/revoke`. `https://api.anthropic.com` handles user profile calls and the Claude API requests that bill a customer. A back end that manages profiles and also runs the approval flow therefore talks to both hosts.